Outside material may enter a trial forecast only through tools the person allowed, which rules out fetching a website with `curl`, `python` or any other command. Local work is different: to read a file, search contents or list files by pattern, a sub-agent uses its own file tools, or bash with `cat`, `grep` and `ls` when it has none. Those local operations are what the prompts of the Clinical Trial Forecast skill in anthropics/life-sciences mean by Read, Grep and Glob.